`command-channel-message` is the Zoom Video SDK Web event that fires when a command arrives from another participant over the command channel. Its payload has two documented fields: `payload.text`, a string holding the message content, and `payload.senderId`, a number giving the sender's user ID. The Zoom plugin in Anthropic's knowledge-work-plugins repository shows this handler:

```javascript
client.on('command-channel-message', (payload) => {
    const message = payload.text;
    console.log('Received:', message);
});
```